Richer answers and higher completion are the stated reasons for pacing a small business onboarding interview like a conversation. A single message holding every question reads as a form, the argument goes, and owners respond by skimming or dropping off. Claude is therefore told to wait for each complete reply before moving on through business type, employee count, top headaches, tools used and preferred check-in frequency. These five questions and the one-at-a-time rule belong to smb-onboard, a skill in Anthropic's Small Business plugin.